**Tracing who made a Claude API key**

The creator of an API key is either a user or a service account, reported by its ID along with the type `"user"` or `"service_account"`. Not every key has this information: legacy keys, workload-identity-federated keys and system-created keys show `null` because no creator is recorded. In the Claude API, the field carrying this detail on the `APIKey` object is `created_by`.